**`until_done()` and tool calls held at an early exit**

`until_done()` resumes an Anthropic Python SDK tool runner whose loop was left early, and it runs any tool call that was still held at that point, for example through `runner.defer_tool_call()`. A runner given the beta `resumption` token runs it as well. Only a new runner on the same message thread gives the held call an error result instead. One exception applies: if the reply stopped at `max_tokens` or `server_timeout`, `until_done()` merely stops holding the call, and the next runner on the thread runs it.